**Require this computer** is an option for scheduled tasks in Claude Cowork. It turns on when you pick a folder for Claude to work in while setting up a task manually in the **Create scheduled task** modal. With it on, the task runs only while your computer is awake and Claude Desktop is open. The option is offered only to organizations with Computer access turned on.